Seven days without approval from one child organization may allow an eligible admin of a different organization to approve for it, though this isn't guaranteed. Editing the list of proposed parent organization admins affects earlier sign-offs: all child organizations under the parent are asked for approval once more. Both rules belong to enrollment in Claude centralized management at admin.claude.com, which is in beta on Enterprise plans.